The Files API, the Claude Platform's storage for documents that agents read and write, gained three things when it became generally available. Anthropic listed them as automatic file expiration, 5x higher rate limits, and 1 TB of storage per organization. The API lets developers upload a document once, reference it by ID in later requests, and download files an agent creates.